**Q: Our portfolio system runs reports but its connector gives no holdings. What does `/pre-meeting` do for performance?**

It runs a report. The pre-meeting skill of Claude for Financial Advisors handles such a system according to `partials/rules/report-only-systems.md`. For performance, drift, gains, fees or flows, Claude runs the report for the review period: QTD for a quarterly review, YTD or 1yr for an annual one, and the advisor's window for an ad hoc one.

If no report can be run, or none returns data for the period, Claude states the AUM figure it has and marks performance, drift, fees and flows "— pending [system] report" rather than presenting AUM as the full portfolio picture. Where the custodian is connected, the AUM figure is the custodian's.